**Two quick ones on Managed Agents webhooks: can I hear about outcome evaluations finishing, and about someone renaming or reconfiguring a session?**

Both have a webhook in Claude Managed Agents (beta). For evaluations, subscribe to `session.outcome_evaluation_ended`, which fires when outcome evaluation for a single iteration has completed. Its scope is one iteration, so read it as "this iteration was evaluated."

For edits, use `session.updated`. It fires when session properties change, for example when the name or configuration is updated. Since webhook events include only the event `type` and `id`, neither one delivers the full object. Make a `GET` call for the object after the event arrives to see its current state.